Standard end customer onboarding for Enterprise Frontier Safeguards (EFS, beta) on Claude Models on Google Cloud (Google managed) covers a new customer who uses the platform's product and the platform's bucket. It has four stages in a fixed order:

1. Match the customer against Anthropic's eligibility list.
2. Create their user profile and mark it as eligible.
3. Confirm that the profile's EFS status is `active`.
4. Send a test request.

Anyone who doesn't fit that description is a special case, and onboarding changes for them.